**Forgot a field in my SDK class. Will Claude include it if the prompt asks?**

*My prompt requests a `confidence` score, but the class I hand to the SDK for Claude structured outputs has only `label` and `reason`. I assumed the prompt would win.*

The schema wins. Every object in a structured outputs schema has to set `additionalProperties` to `false`, and that closes the object: a key the schema doesn't list can't be returned. Add `confidence` as a field of your class, or to `properties` if you write the JSON Schema by hand:

```json
{
  "type": "object",
  "properties": {
    "label": { "type": "string" },
    "reason": { "type": "string" },
    "confidence": { "type": "number" }
  },
  "required": ["label", "reason", "confidence"],
  "additionalProperties": false
}
```

Opening the object isn't an option, since any other `additionalProperties` value returns a 400 error.